**Q: Strange one. I made a mistake in the denied domains of our Claude Code managed sandbox, and now the allowed domains, which I never touched, stopped working. Bug?**

That is intended in Claude Code v2.1.283 and later. In a managed `sandbox` block, an invalid deny list suspends its matching allow lists until you fix it. While `network.deniedDomains` or any entry in it is invalid, Claude Code also withholds `network.allowedDomains`, so the managed allowlist grants nothing.

Filesystem rules are paired the same way. While `filesystem.denyRead`, `filesystem.denyWrite`, or any entry in either one is invalid, Claude Code withholds both `filesystem.allowRead` and `filesystem.allowWrite`. A single bad entry is enough to trigger this. Repair the deny list, and the allow lists are no longer withheld.